An on-call engineer at a logistics company added OpenTelemetry tracing to a Python service that runs a Claude Managed Agents session. Her exporter showed the requests her code sent, but nothing for the model runs or the agent's bash commands. She assumed her setup was broken.

It was working correctly. A Managed Agents session runs the agent loop on Anthropic's infrastructure, inside an environment, the container where the agent's tools execute. The turn, model-request and toolset-tool spans (a span is one timed step) are therefore API spans, emitted on Anthropic's side, and they never pass through her process.

To receive them, she registers a destination once in the Console: her backend's OTLP HTTPS endpoint and auth header. API spans are available on the Claude API only. Claude's OpenTelemetry tracing is in beta, so span names and attributes can change between versions.